At an agricultural analytics startup, Mateo wants terminal sign-ins to last only as long as the token does, with nothing saved to renew them. He is unsure whether the change will disturb the agronomists who use Claude Desktop.

The startup uses in-app Workforce Identity sign-in for Google Cloud with the `broker` flow, the operating system's Microsoft Entra sign-in. It manages Claude Code from the Enterprise Admin Console and allows Claude Code to sign in with the browser instead. To store no refresh token, Mateo turns on **Omit offline_access** on the **Connection** page, and if **Scopes** is filled in, he leaves `offline_access` out of it. Developers then sign in again whenever the token expires. As for the agronomists, **Scopes** also applies to Claude Desktop, whereas **Omit offline_access** doesn't change Claude Desktop's sign-in while the flow is `broker`.